Shutting down a seasonal tax-reminder app, Pedro asks Terraform to remove its keyless Claude API setup, and the service account refuses to go. In his file, the rule points at the account and the issuer with pasted ID strings.

The Claude API can't archive a Workload Identity Federation issuer or a service account while a rule that isn't archived still refers to it. The rule has to go first. Terraform follows that order when the rule's `issuer_id` and `target.service_account.service_account_id` are written as references to the other resources instead of as literal strings.

Inside the `anthropic_federation_rule` resource of Anthropic's Terraform provider, Pedro writes:

```hcl
issuer_id = anthropic_federation_issuer.github.id
target = {
  service_account = { service_account_id = anthropic_service_account.ci.id }
}
```

Terraform now destroys the rule ahead of the issuer and the service account.